**Q: First thing to build when following the Zoom plugin's co-browsing guide?**

An authentication server. The customer support co-browsing guide in the Zoom plugin (anthropics/knowledge-work-plugins) makes this step 1, using Express. Its `server.js` defines a `POST /cobrowse-token` endpoint that pulls four values from the request body: `role`, `userId`, `userName` and `caseId`. The handler signs a JWT for the Zoom Cobrowse SDK, records the session for tracking by calling `logCobrowseSession(caseId, userId, role)`, and responds with the token as JSON. Abridged, with payload construction and signing left out:

```javascript
app.post('/cobrowse-token', (req, res) => {
  const { role, userId, userName, caseId } = req.body;

  // build the payload and sign it, producing `token`

  logCobrowseSession(caseId, userId, role);

  res.json({ token });
});
```